# Plugins synced from claude.ai in Claude Code

Every Claude Code plugin has an id of the form `<name>@<origin>`. The origin `synced` marks a plugin that was turned on for a claude.ai account, either by the account holder or by an organization for its members. Such a plugin loads as `<name>@synced` next to any plugins installed from marketplaces. It belongs to no marketplace and has no install record.

Synced plugins reach three kinds of session, and the download happens differently in each.

**Cowork.** When the session starts, Claude Code downloads the plugins into that session's own environment.

**Cloud sessions.** The download takes place when you start a session, or when Claude starts a thread in your project. Self-hosted environments have their own differences on Amazon Bedrock or Google Cloud's Agent Platform.

**Terminal sessions.** You must be signed in with your claude.ai account and running Claude Code v2.1.273 or later. On every start, Claude Code performs one background sync. It fetches plugins that are new or updated and removes those that you or your organization have switched off. Because the sync runs in the background, it can finish after the session is under way. When it adds or removes a plugin in an interactive session, you can see `Plugins changed. Run /reload-plugins to activate.`

In the terminal, a synced plugin is trusted like a marketplace plugin you installed yourself. Its skills, agents, hooks, MCP servers, and LSP servers all load. An organization that enables a plugin with hooks and an MCP server for its members therefore delivers those components to their terminal sessions, not only the skills.